**Will old sessions ever disappear from my Postgres table?**

*I'm new to this and set up the Postgres session store example from the Claude Agent SDK for Python. The table just keeps growing. Does it clean up after a while, or did I miss a setting?*

You didn't miss one. The reference adapter `PostgresSessionStore` never deletes rows on its own, so expiring transcripts according to your compliance requirements is up to you. One approach is a scheduled delete against the `mtime` column, which holds an epoch-millisecond timestamp:

```sql
DELETE FROM claude_session_store WHERE mtime < $cutoff
```

Here `$cutoff` is the oldest time you want to keep. The other approach is to partition the `claude_session_store` table by `mtime`. The adapter is reference code rather than a maintained production package.